**Fallback on Google-operated Claude: does the server do it or do I?**

Your code does it. On Claude Models on Google Cloud (Google managed), server-side fallback is on the list of unsupported features. That feature is the one you request with the `fallbacks` parameter, so a design built around that parameter won't work on this offering. Use the client-side fallback pattern in its place.

If you're migrating from Claude Models on Google Cloud (Anthropic managed), include `fallbacks` in your search when you check the code for unsupported features, and plan the client-side version before production traffic moves to the Google managed offering.